**Do a user's hooks fire when a Claude Code mod notifies?**

In a running session they do, whether or not a terminal notification goes out. Having notifications turned off (answer `disabled`) or having no terminal (answer `no-surface`) doesn't stop them. Timing does: a call before session start or while Claude Code is exiting triggers no hook. One hook is always skipped, namely the one the mod notified from, which keeps a notifying `classic.Notification` hook from being called for its own message. For `$.ui.notify` calls, the user's `Notification` hooks see the type `plugin_notification`.